**When Claude picks one of my functions, who actually executes it? I'm on TypeScript and would rather not build a dispatcher.**

The Anthropic TypeScript SDK can do the dispatching for you through `client.beta.messages.toolRunner()`. A tool here is one of your own functions, described with a name, an input schema and a `run` implementation. You hand the tools to the runner together with the model and messages. When the chosen model generates inputs for a tool, the runner routes them to the matching tool and passes the tool's result back to the model, so the loop isn't yours to write. Note the `beta` in the path.

```typescript
const client = new Anthropic();

const finalMessage = await client.beta.messages.toolRunner({
  model: "claude-opus-5-6",
  max_tokens: 1000,
  messages: [{ role: "user", content: "Is it foggy in Oakland?" }],
  tools: [weatherTool] // a tool created with betaZodTool
});
```